**Claude Code 2.1.181: Bun 1.4, streaming and auto-retry**

Claude Code 2.1.181 upgraded the Bun runtime bundled with the tool to version 1.4. It also improved the streaming of long paragraphs, so that text appears line by line instead of waiting for the first line break. A third change concerned auto-retry: when the API connection drops in the middle of thinking, the request now retries automatically instead of showing "Connection closed while thinking".